Two engineers at a car-rental company each tagged model calls with a branch label, a few months apart. One named the header `x_branch_code` and the other named it `x-branch-code`. Both entries sit in the settings of the fleet-support agents, which are about to move from 0.18.0 to 0.20.0.

Self-hosted Claude Managed Agents 0.20.0 sees these as one name written twice. In `inference.headers`, the setting for custom headers, the server reads `_` as `-`, so `x_branch_code` turns into `x-branch-code`. A repeated name prevents the server from starting.

Keep one entry of the pair and remove the other in the new release's files. To find similar pairs, read through `inference.headers` with every underscore swapped for a hyphen. That pass also reveals names that become reserved, such as `x_api_key`, which has to be deleted.